Exit codes for the Claude Code `claude plugin` shell subcommands follow one shared rule: `0` means success and `1` means failure. Two subcommands extend that rule. `claude plugin validate` also uses exit code `2`, which signals an unexpected error. `claude plugin eval` adds further exit codes of its own on top of the shared pair. A script that calls either one should expect more than two possible values.